**Troubleshooting: a Plugins API scan ends `errored` with `scan_invalid_archive`**

*Symptom.* In the Claude Platform Plugins API, a plugin version's `content_scan.status` is `errored` and its `reason` is `scan_invalid_archive`. Requests that send the `ce-plugins-2026-09-01` beta see the reason with hyphens in place of underscores.

*Cause.* The content scan refused or could not process the version's archive. One cause is very repetitive content. Another is a pair of file paths that differ only in letter case, Unicode normalization, or trailing dots and spaces. A plugin synchronized from Git can contain such a pair, for example `Read.md` and `read.md`.

*Fix.* Scanning the same archive again does not help. Change the files (for colliding paths, rename one of them) and store a new version. The route depends on the plugin's owner and marketplace:

| Plugin | How a new version is stored |
| --- | --- |
| Organization-owned, `manual` marketplace | Upload a version through the API. Members can lose the plugin if it is not pinned, meaning `served_version_id` has not been set to fix the version they receive. |
| Member-owned, `manual` marketplace | The owner stores it in claude.ai. The API cannot upload to this plugin. |
| Marketplace synchronized from Git | Edit the repository, and the next synchronization stores the version. Someone who manages the marketplace can start one in claude.ai, but the API cannot. |

*If the reason is `scan_did_not_finish` instead.* That case calls for a new scan of unchanged files. The API has no scan request, and reading a version never triggers a scan. For an organization-owned plugin in a `manual` marketplace, upload the same files as a new version. Alternatively, use the retry in claude.ai if it is offered, which covers the waiting version or, when none exists, the served version. With neither route open, contact support.